**`$.classic.SessionStart` in a test for a restored count**

`$.classic.SessionStart({ source: 'clear' })` runs a Claude Code mod's `classic.SessionStart` hook as `/clear` would. This TypeScript test stubs the store to hold 7, answers and fires the event, mounts the pane, opens the second tab and looks for `Count: 7`. It passes only when the hook copies the stored value into `$.state` before the pane draws. If the mod lacks that hook, the pane shows `Count: 0`, `find` returns `undefined`, and `toBeDefined` fails.

```typescript
import { expect, test } from 'claude-code/testing'

const PANE = {
  plugin: 'hello-tabs',
  component: 'Pane',
  requestId: 'hello-tabs',
  viewport: { columns: 100, rows: 30 },
  props: {
    title: 'Hello tabs',
    isFocused: true,
    bodyColumns: 60,
    placement: 'inline',
    scroll: { offset: 0, bodyRows: 10 },
    view: {},
  },
} as const

test('the saved count comes back after /clear', async ($, on) => {
  on('store.get', () => ({ value: 7 }))
  on('classic.SessionStart', () => ({}))

  await $.classic.SessionStart({ source: 'clear' })

  const ui = await $.ui.mount({ ...PANE, surface: 'terminal' })
  await ui.press({ key: 'tab-two' })
  expect(await ui.find({ type: 'Text', text: 'Count: 7' })).toBeDefined()
})
```